**A held message vanished after five minutes**

In an interactive terminal session, Claude Code may ask you whether to let a cross-session message through, showing who sent it and a preview. This happens when its default permission-mode rules hold the message. Choosing **Approve** hands Claude that single message, whereas **Deny** or a dismissal discards it. Leaving the question unanswered also discards it: after five minutes by default, the dialog closes. One exception is a background session with no terminal attached, where it stays open. The deadline is the `dialogExpiry` setting.